**What happens in business-pulse if there's no earlier period to compare a number with?**

Claude writes "(no prior baseline)" and keeps the field rather than omitting it. The business-pulse skill in Anthropic's small-business plugin requires every number to carry a delta, meaning its change against the prior period, wherever one is available. That applies even to absolute snapshots: the cash balance still shows a week-over-week delta. The skill's reasoning is that "A number without a comparison is a missed insight," and skipping the delta appears on its list of things Claude should not do.